An astronomy club has dozens of open sessions with its telescope-booking assistant, all started on Claude Managed Agents last month. Omar wants a script that patches each one so that the assistant can chat while a slow sky-conditions check runs.

That script can't be written. The capability he wants is async tools, which let the agent keep working while tool calls run, and `async_tools` is create-only: no session update turns it on or off. The existing sessions, created without the field, stay at `{"type": "disabled"}`. Only new sessions can have it, with the field passed next to `agent` and `environment_id` in the Python SDK:

```python
session = client.beta.sessions.create(
    agent=AGENT_ID,
    environment_id=ENVIRONMENT_ID,
    async_tools={"type": "enabled"},
)
```

The rule also works in reverse. If a member later prefers the old behavior, a session created with async tools can't drop them, so Omar would start a new session without the field.